Sales at a target company are rising, and a commercial diligence consultant wants to learn from its executives why, and whether rivals could take those sales away.

Two question groups in the `dd-meeting-prep` skill address this. The skill is in the private-equity plugin of Anthropic's anthropics/financial-services repository, and both groups are for management presentations.

Revenue & Growth covers revenue by customer, segment and geography. It asks, "What's driving growth? Price vs. volume vs. new customers". It also covers what the sales cycle looks like, how win rate has trended, and where management sees the biggest growth opportunities in the next 3-5 years.

Competitive Positioning asks, "Who do you lose deals to and why?" It then asks what the company's moat, or lasting advantage, is and how defensible it is, and how customers evaluate the company against alternatives.